The Usage Terms of the CoCounsel Legal connector, set out on its Claude marketplace listing page, address who controls content reached through it. Thomson Reuters content accessed through the connector, along with any output containing it, remains Thomson Reuters content. It stays subject to the Usage Terms and to the Agreement, which is the organization's agreement with Thomson Reuters for CoCounsel Legal. Connecting gives no additional rights to the content, and an organization may use it only for its ordinary internal business purposes.